**Q: I've watched AI coding tools change a lot and can't quite sort the stages out. How does Cursor's co-founder divide up the history?**

Michael Truell laid out four eras in his Q&A with Anthropic. In order, they are the tab era, the assistive editor era, the coding agents era, and now remote agents, the stage he described as current at the time of the interview. He also identified an obstacle, saying, "One of the important blockers to tackle is giving coding agents their own computer." Truell said that Cursor, his AI coding platform, had been doing recent product work on remote coding agents that can run for long periods of time.